ga4-tracking-fix is the skill in Google Analytics Skills by PaidSync.ai, a Claude marketplace plugin, that repairs Google Analytics 4 (GA4) setup problems found in an audit. It works through them one approved change at a time. Its fixes include marking or unmarking key events, registering custom dimensions, linking Google Ads, setting data retention and adjusting enhanced measurement.